**ngrok in local Zoom App development**

ngrok is a tool that provides an HTTPS tunnel to a server running on the developer's machine. The Zoom Apps SDK Debugging Guide in the Zoom plugin for Claude describes it as required for local work, because Zoom Apps need HTTPS. After installing ngrok from https://ngrok.com, the developer starts the tunnel:

```bash
ngrok http 3000
```

The next step is to copy the URL that results, which has the form `https://xxxxx.ngrok.io`.